Cyber defense engineers can capture their expertise at the moment they author a detection, setting out how it should be triaged, investigated and optimized, and have that expertise applied to every alert. The open standard for doing this is called detection skills. It enables security teams on different platforms to encode and share their judgment with the community. Vega created it on top of Anthropic's Agent Skills format and published it at detectionskills.io.